At a trade show demo, a solar installer's quoting assistant will run on a large screen with a side panel labeled "What the assistant is considering." The developer had planned to fill that panel with canned sentences.

Real content is available from the Claude API. The `thinking` parameter has a `display` field, and setting it to `"summarized"` gives thinking blocks, the parts of a response that hold Claude's reasoning, text that can be printed. In the Python SDK:

```python
response = client.messages.create(
    model="claude-opus-5-6",
    max_tokens=16000,
    thinking={"type": "adaptive", "display": "summarized"},
    tools=[get_record],
    messages=messages,
)
for block in response.content:
    if block.type == "thinking" and block.thinking:
        print(f"[thinking] {block.thinking}")
```

In this request, `get_record` is the assistant's lookup tool. The panel needs a sensible empty state, because claude-opus-5-6 with adaptive thinking can leave out the thinking block when its next step is obvious.